**How picky is the syntax of the Claude for Government tenant allowlist header? Our appliance lowercases header names, and I need to allow two tenants.**

Lowercasing the name is fine: `Anthropic-Allowed-Tenant-Ids` may be sent in any casing, because header names aren't case-sensitive. The value holds one or more tenant IDs with commas between them, and spaces around an ID are ignored. Two tenants look like this:

```text
Anthropic-Allowed-Tenant-Ids: umb_00000000-0000-4000-8000-000000000000, umb_11111111-1111-4111-8111-111111111111
```

Put both IDs in one header instead of sending two headers. Casing does matter inside the value: the UUID in each tenant ID must be lowercase, or it is rejected as invalid.